**Recognizing an `external_key_validation` object from the Claude API**

A JSON object whose `type` is `"external_key_validation"` holds the result of testing an external key config against a customer's KMS (key management service). Two more fields come with it: `status`, limited to `"success"` or `"failure"`, and `error`, which is null unless the status is `failure`, in which case it contains a message string. This three-field object is what the Claude API returns from Validate External Key, `POST /v1/organizations/external_keys/{external_key_id}/validate`.